Thirty words is the most dialogue that one Seedance 2.0 R2V (reference-to-video) segment should carry. Going past that number makes the delivery collapse to what the QuickDesign skill's UGC video pipeline calls "chipmunk speed". The warning is part of that pipeline's list of things not to do when producing talking-avatar promo videos, published in the anthropics/claude-plugins-community GitHub repository.